Suppose a team on a Team or Enterprise plan, the plans with GitHub Enterprise Server (GHES) support, keeps its internal Claude Code plugins in `platform/claude-plugins` on its self-hosted GitHub instance. Typing only that short path would send Claude Code to github.com, since that is where the `owner/repo` shorthand resolves every time. To reach the company's own host, the developer gives `/plugin marketplace add` the complete git URL, preferably over HTTPS:

```bash
/plugin marketplace add https://github.example.com/platform/claude-plugins.git
```